**Subscribing to MCP task notifications without declaring the extension**

A Model Context Protocol (MCP) client that asks for task status notifications but never declared the `io.modelcontextprotocol/tasks` extension capability gets an error back. SEP-2663, the Tasks Extension proposal created 2026-04-27, requires the server to answer with a JSON-RPC error that names what is missing. In the SEP's example, the error's `data` is:

```json
{
  "requiredCapabilities": {
    "extensions": {
      "io.modelcontextprotocol/tasks": {}
    }
  }
}
```

The example's message wording is illustrative only, not normative. Its code is `-32021`, labeled MISSING_REQUIRED_CLIENT_CAPABILITY.